**Q: I thought an agent on Claude Managed Agents had no way to carry what it learned about a customer into a later session. Is that so?**

No, memory stores exist for that. `CMA_remember_user_preferences.ipynb` in the anthropics/claude-cookbooks repository teaches them with a shopping agent that learns a customer's preferences in one session and recalls them in the next.

The notebook covers creating a store with `memory_stores.create` and attaching it through `resources`, where each attachment can carry its own `instructions`. It shows how to inspect and seed memories from your own application. It also combines two stores: a per-customer read-write store and a brand-wide read-only store.